A profile cannot be adjusted before it exists, so the regulatory-legal plugin in Anthropic's claude-for-legal repository checks for one ahead of any edit. Claude is instructed to read `~/.claude/plugins/config/claude-for-legal/regulatory-legal/CLAUDE.md` along with `~/.claude/plugins/config/claude-for-legal/company-profile.md`, the shared file in the parent directory. A missing plugin config, or one with `[PLACEHOLDER]` values left in it, means Claude sends the user to the first-run setup skill, `/regulatory-legal:cold-start-interview`. This check is the opening step of the `/regulatory-legal:customize` skill.